Leila manages a university research lab and is drafting a one-page guide for new students. The lab's AI agents use a hosted recall service, and she wants the guide to sort its tools into groups, starting with the ones that mention rooms and the ones that remove things.

The service is MCP Memory, Mnemoverse's plugin in the Claude marketplace, which has 12 tools. Four of them are room-related:

```
memory_create_room
memory_invite_to_room
memory_join_room
memory_list_rooms
```

Two are deletion tools:

```
memory_delete
memory_delete_domain
```

One spelling detail matters for Leila's guide: `memory_list_rooms` ends in the plural, while the other three room tools end in `room`. She should also list `memory_delete` and `memory_delete_domain` on separate lines, because MCP Memory offers them as two distinct tools. Together these groups account for six of the plugin's 12 tools.